The tone-by-channel guide in the brand-review skill of Anthropic's Marketing plugin assigns a tone to each place where a brand publishes. Blogs should be informative, conversational and educational. LinkedIn calls for writing that is professional, thought-provoking and concise, while Twitter/X calls for punchy, direct and sometimes witty posts. Email marketing should be personal, helpful and action-oriented, as in the skill's example, "We put together something we think you'll find useful."